**`start_coordinate` arrives unscaled, like every other point**

`start_coordinate`, `coordinate` and both corners of a `zoom` call's `region` are pixel positions in the screenshots that a driver returns. Anthropic's Python and TypeScript SDKs, where the computer toolset is in beta, hand these values to your tool methods unchanged. If your screenshots and the real display have different sizes, the driver converts twice: incoming points go to display pixels, and the position it reports from `cursor_position` goes back to screenshot pixels.